`high` is both the default and the recommended first effort level for Claude Fable 5.1, which accepts all five levels of this token-spending control. `xhigh` and `max` serve the most capability-sensitive agentic and coding work. `medium` and `low` serve routine or latency-sensitive work, but only once evals confirm that quality holds. From `high` upward, `max_tokens` should be large, since it is a hard cap on total output: thinking plus response text. The Messages API reads the level from `output_config.effort`.